**Requests failing behind a proxy on Bedrock**

Diego administers Claude Code for an engineering group that reaches Bedrock through a company proxy and selects its model by inference profile ARN. After the group updated, requests began to fail at the proxy.

One change to check is in Claude Code 2.1.359 (January 5, 2027), which turned effort on by default on Bedrock, Vertex AI and the Claude apps gateway. The new default includes model names that Claude Code doesn't recognize, such as newer models and inference profile ARNs, so Diego's setup is covered.

If requests fail behind a proxy after this change, the fix is an environment variable:

```
CLAUDE_CODE_MODEL_CAPABILITIES=-effort
```

The value starts with a dash. The same variable is the remedy for proxy failures of this kind on Vertex AI and the Claude apps gateway.